Mei trains new staff at a state licensing board. Her handout says to pick a mode before typing, but a trainee's copy of Claude Desktop shows nothing to pick, and the trainee thinks the installation is broken.

The difference comes from the app version. In Claude Desktop for Claude for Government, earlier versions had the user choose between Chat, for questions, and Cowork, for work in folders. In version 4 or later, the home screen has one message box and no choice to make. The trainee types what she needs in that box, and her earlier conversations are in the sidebar. Mei revises the handout into two parts: people on version 4 or later just type, and people on earlier versions who see Chat and Cowork choose one first.